**Before and after: behavior changes in Claude Code 2.1.290**

Version 2.1.290 of Claude Code, Anthropic's terminal coding tool, replaced several earlier behaviors. The table sets each old behavior beside the new one.

| Area | Before 2.1.290 | In 2.1.290 |
|---|---|---|
| `pyright` in the Bash tool | It was treated as a read-only command. | The tool asks for permission first. |
| `ps` in the Bash tool | Some forms ran without asking. | More forms ask for approval. |
| Enabling Claude in Chrome | A project's settings files could turn it on. | They cannot; use `--chrome`, `/chrome` or user settings. |
| `browser_batch` timeout | The call had 60 seconds. | The call has 90 seconds before it is reported as timed out. |
| MCP server blocked by a network proxy (HTTP 403) | It was retried three times at startup. | Those retries no longer happen. |
| Long text in plugin hooks | It was refused or dropped silently. | It is clipped and logged. |

Other changes altered wording or widened a setting's reach. `CLAUDE_CODE_DISABLE_NONESSENTIAL_TRAFFIC` now also skips the startup connection warm-up. A mod, which is an extension that registers hooks, can call `$.process.spawn` to start a child process; if another mod denies that call after the child ran, the rejection now says that the call ran and a plugin withheld its result.

Background work changed in two ways. A background session whose scheduled task is gone moves to Completed about 20 seconds later, and it can be updated or shut down when idle. Permission prompts that come from background agents show Ctrl+X Ctrl+K, the shortcut that stops all background agents.